**Q: I've debugged for years and my rule is one change at a time. I believe the riv2025-long-horizon-coding-agent-demo guide holds its agent to the same thing. Does it?**

It does. Making multiple changes at once is the first of five anti-patterns named in the Debugging Guide of Anthropic's archived `riv2025-long-horizon-coding-agent-demo` repository, and the remedy given is "Change one thing, test, repeat."

The other four each come with a correction too. Instead of ignoring error messages, the agent should read the full stack trace. Instead of assuming without verifying, it should always confirm with logs or tests. Instead of fixing symptoms, it should ask "why" until it finds the root cause. Instead of skipping git commits, it should commit working states before risky changes.